Customers of a car-rental kiosk assistant have been getting rambling answers since its instructions were rewritten yesterday. The developer needs the old behavior back today, but hasn't yet worked out which sentence caused the trouble and doesn't want to retype the previous prompt from memory.

In Claude Managed Agents, every update that changes an agent creates a new numbered version, and past versions are immutable, so the earlier system prompt still exists intact. The rollback is to pin new sessions to the prior version while debugging. If the rewrite produced version 8, create sessions on version 7 (Python SDK):

```python
session = client.beta.sessions.create(
    agent={"type": "agent", "id": "agent_abc123", "version": 7},
    environment_id=environment_id,
)
```

Version 8 remains the latest, so any code that passes only the agent ID string still gets the regressed prompt until a fixed version is published.